# Troubleshooting: "Already submitted by another organization"

**Where it appears:** the developer portal for Anthropic's directory of plugins and connectors, at claude.ai/directory/manage.

**Symptom.** You select **Submit for review** for a plugin bundle, and the portal refuses with **Already submitted by another organization**. You submitted the same plugin before through the Claude Console form.

**Cause.** That earlier Console form for plugin submissions is no longer supported, but the submission you made through it still exists. Until it is withdrawn or moved, the portal can refuse a submission for the same repository and folder.

**Diagnosis.** Open **Plugin submissions** in the Claude Console, find the submission and check whether it has a **Withdraw** button. The fix depends on the answer.

**Fix when Withdraw is present.** Select **Withdraw**. Then go to claude.ai/directory/manage and submit the plugin again from a claude.ai account. The listing belongs to the organization you submit from, so use the one that should own it long term.

**Fix when Withdraw is absent.** Don't start a new submission in the portal. Email `directory@anthropic.com` and ask to have the Console submission moved to the developer portal. If you already saved a portal draft for the same repository and folder, delete that draft before you send the email.

**If the Console isn't the explanation.** For a plugin bundle, the first organization to submit a given repository folder holds that listing, and the portal refuses a second organization's submission of the same folder. Check whether the plugin was already submitted from a different organization.